Rafael's workshop assistant streams Claude's answers into ElevenLabs speech and plays each piece of audio the moment it arrives. Through the speaker he hears small silences and crackles, even though the text and the speech generation are both fast.

He has reached a problem that the Claude Cookbook's ElevenLabs voice assistant notebook lists as a production challenge beyond basic streaming: continuous audio playback. Audio chunks have to play seamlessly, without gaps or crackling. Getting there requires careful buffer management and pre-buffering strategies, which means holding some audio in reserve ahead of playback.

A working example exists in the Cookbook's Python script `stream_voice_assistant_websocket.py`. It combines Claude streaming and WebSocket-based text-to-speech with a custom audio queue for gapless playback, so Rafael can study how the queue sits between the incoming chunks and the speaker.